Six system prompts were tested in the support-desk prompt-audit evaluation that Anthropic ran in early August 2026. Each took the same clean prompt and added one pattern common in prompts written for Claude Opus 4.8 and Claude Sonnet 4.6. The workload was 44 support tickets with deterministic grading. When the prompts written for Claude Opus 4.8 ran unchanged on Claude Opus 5, the cost per ticket was 36% higher than it had been on Claude Opus 4.8, and accuracy did not change.